Simple, repetitive commands have their own template among the slash command examples in the plugin-dev plugin of Anthropic's claude-plugins-official repository. The template puts `model: haiku` in the command's YAML frontmatter and follows it with a short placeholder body, "Quick simple task...". The example `/quick-fix` command in the same file uses that model setting as well. The command-development skill for Claude Code names the template Pattern 5, Fast Execution.